Sections, a task board, a status page and ACTVOX.md are the pieces involved when Claude sets up or reorganizes an ActVox workspace, whether for a team, a project or a client. An interview with the user comes before anything else, followed by a proposal for an exact structure. Within the ActVox plugin for Claude, this is the role of the actvox-team-setup skill.